### Mapping the branches of a paused compaction

*Writing unit tests for a chat function that sets `pause_after_compaction` and keeps recent turns. Which cases should I cover?*

Cover three, all decided by the `compaction` block that threshold compaction (beta, `compact-2026-01-12` header) may put in `response.content`:

1. **No block.** The response is the reply, so you append it and make no second call.
2. **A block with a summary.** The history is rebuilt as the block followed by the preserved recent messages, and a second request fetches the reply.
3. **A block whose `content` is `None`** (Python). No summary was generated, so the history stays intact and the second request goes out with all of it.

With async tools, add tests for keeping the original list when a call was still running at the block or a preserved message answers an earlier call.